**Must Claude always be disabled before a Terraform channel removal in Claude Tag?**

Our runbook says to set `enabled = false` first, every time. This Slack channel falls under a restricted compliance configuration, though. Does the step still apply?

**Answer:** Skip it in your case. Under a restricted compliance configuration, removing a channel from Claude Tag works while Claude is on, and you should not change `enabled`. Your first apply needs only `deletion_protection = false` on the `anthropic_beta_claude_tag_slack_channel` resource, outside `settings`. After that, delete the resource block and run `terraform apply` again.

The runbook step fits the usual case, where the Claude Tag API refuses a removal while Claude is on, including when it is on by inheritance. That API is in beta and available to Claude Enterprise organizations only.